**Q: Looking at the Playground plugin's code-map colors, databases and third-party APIs both seem to be pink. So they share one fill?**

They don't. Both are pink, but they sit in two layers with two different values. In the light-theme palette of the code-map template in Anthropic's Playground plugin, which sets the fill color for the component boxes (nodes) in an architecture diagram, the Data layer uses #fce7f3, labeled pink-100. It covers database, cache and storage. The External layer uses the darker #fbcfe8, labeled pink-200, and covers third-party services and APIs. A cache node would get #fce7f3, while a node for a third-party service would get #fbcfe8.